**My GitHub Actions IAM user has `sts:AssumeRole`. That's all `role-to-assume` needs for the long-horizon coding agent demo, right?**

No, it needs a second permission. According to LEARNINGS.md in the archived `anthropics/riv2025-long-horizon-coding-agent-demo` repository, configuring `role-to-assume` in `aws-actions/configure-aws-credentials@v4` requires both `sts:AssumeRole` and `sts:TagSession`.

The document records this exact gap from a deployment of the project to a new AWS account. The GitHub Actions IAM user could call `sts:AssumeRole` but could not call `sts:TagSession`, which left it short of what role assumption required. The fix was to add `sts:TagSession` alongside `sts:AssumeRole` in that IAM user's policy.